**Q: If I tick off half the Cowork setup checklist on my laptop, will my progress be there when I open it on my desktop?**

Don't count on it. The Claude Cowork setup checklist on Claude Academy saves your progress in the browser you're using, so go back to that same browser when you want to pick up where you stopped. The checklist is part of the planning stage on the "Set up and govern Cowork" page, and its purpose is to help a rollout team get the fundamentals in place so that their colleagues can start using Cowork.